A Claude Code user on Claude Platform on AWS can get fresh AWS credentials on demand while keeping the session open, provided that a login command such as `aws sso login --profile my-profile` is stored in the `awsAuthRefresh` setting. Claude Code executes that command and reads the credentials again, with no restart. The path to trigger it starts at `/login`, continues with **3rd-party platform**, and ends under **Using 3rd-party platforms** at the entry **Claude Platform on AWS · refresh credentials**.